The projectile task in the sample report of the Claude Cookbook "Tool evaluation" notebook (September 10, 2025, model set to `claude-sonnet-4-6`) was marked correct at `87.25`, after 12 tool calls and 31.06s. Because the Python calculator tool lacked trigonometric and square root functions, the agent used 0.7071 for cos(45°) and sin(45°) and an exponent of 1/2 for the root:

```python
50 * 2 * 0.7071
50 * 0.7071 * 2 - 0.5 * 9.8 * (2**2)
((70.71)**2 + (51.11)**2)**(1/2)
```

The last expression gave 87.2475569858549, which the agent rounded by hand.